**Q: My MCP server's tool returns screenshots. Can those images come back in tool results when I call Claude through the TypeScript SDK? My parser just reads the text of each item.**

They can. Version 1.23.0 of the Anthropic TypeScript SDK, released on 2026-12-18, added images in MCP (Model Context Protocol) tool results. To use the feature, send the beta header `mcp-client-2026-11-21` in place of earlier MCP beta headers.

Your parser needs a change as well. In the beta types, the items of `mcp_tool_result` content became text or image blocks. Code that assumes every item is text has to check each item's type before reading it, and then handle image blocks separately from text blocks.